**Q: I put our parent group `Engineering` in the Claude apps gateway's allow list, figuring everyone in its sub-teams would inherit access. The `Platform` sub-team can't sign in. Why?**

Listing the parent isn't enough on its own. The optional `oidc.allowed_groups` setting in `gateway.yaml` restricts sign-in to members of the identity provider (IdP) groups you list, and the Claude apps gateway matches group names exactly. To admit members of a nested group, either list that nested group itself or configure the IdP to emit flattened membership.

```yaml
oidc:
  allowed_groups: [Engineering, Platform]
```

Check two other things as well. Matching is case-sensitive, so `engineering` doesn't match `Engineering`. The setting also requires your IdP to emit groups in the first place.